The Java builder method `outputConfig()` has a limit on the classes it accepts for Claude structured outputs (JSON responses that follow a schema). The Claude Java SDK derives a JSON schema from the class and checks that schema locally. Any constraint that the Claude API does not support is rejected by this check; the SDK does not transform the schema to work around it.

```java
.outputConfig(ContactInfo.class) // derived schema is validated locally
```